Finding out which tasks are due this week, listing workspaces, viewing assigned tasks, searching for projects on a topic such as onboarding, and creating a self-assigned task in a named project are all things a user can ask Claude Code for in everyday wording. In one sample request the task is titled 'Fix login bug' and goes in the Backend project. These examples come from the README of the Asana plugin and assume that the plugin is connected.